Suppliers who receive an order email see the business owner's name on it, and these are people the owner actually knows and deals with. A note that reads as if software wrote it harms that relationship. To prevent this, Claude consults a shared voice profile, found at `../../../shared/voice-profile.md`, before drafting any such message. The step is required by the inventory-planner skill in Anthropic's Small Business plugin, in its guidance on PO drafting and vendor emails.